Kenji volunteers on an open-source mapping library and launches Claude agent sessions from a Go program to work on its code. The repository is public, yet he kept a GitHub credential around only so that each session could mount it.

Version 1.72.0 (2026-09-10) of the Anthropic Go SDK addressed this for Managed Agents. It added support for mounting public GitHub repositories in Managed Agents sessions without an `authorization_token`, the field that carried his credential. On 1.72.0 or later, Kenji can leave `authorization_token` out when he mounts the mapping library. The change was stated for public repositories, so it gives him no reason to drop the token for a private one.

The same release added auto mode tool permissions for Managed Agents. If Kenji wants auto mode for his agents' tool permissions, 1.72.0 is also the Go SDK version that introduced it.